**What happens on the server when someone clicks "Install App" in the Zoom plugin's Hello World Zoom App?**

The link goes to the `/install` route, which starts Zoom OAuth. In this example from the partner-built Zoom plugin for Claude, the route creates a code verifier (32 random bytes as hex), a code challenge (the verifier's SHA-256 hash, base64url-encoded) and a random state (16 bytes as hex). The verifier and state are stored in the session.

```javascript
const verifier = crypto.randomBytes(32).toString('hex');
const challenge = crypto.createHash('sha256').update(verifier).digest('base64url');
const state = crypto.randomBytes(16).toString('hex');

req.session.codeVerifier = verifier;
req.session.state = state;
```

It then redirects the user to `https://zoom.us/oauth/authorize` with `client_id`, `response_type=code`, `redirect_uri`, `code_challenge`, `code_challenge_method=S256` and `state`. The verifier itself is not in that URL; the `/auth` callback sends it later during the token exchange.